A corporate development associate reviewing a valuation workbook spots a column heading reading `2,024`, rows full of zeros, and no sign of whether revenue is in dollars or millions.

Anthropic's xlsx skill, in the anthropics/skills repository, specifies number conventions for financial models that avoid these problems. They hold unless the user says otherwise or the existing file already does something else. Currency uses `$#,##0`, with the unit named in the header, as in `Revenue ($mm)`. Zeros render as `-`, including in percentages. Negatives appear in parentheses. Valuation multiples use `0.0x`. Years are stored as text, `"2024"`, never `2,024`.

The skill gives one format that shows currency, parenthesized negatives and dashed zeros together:

```
$#,##0;($#,##0);-
```